**Q: Why might text overflow in Claude's preview of a deck but fit fine once I open the .pptx in PowerPoint?**

Two different programs are drawing the text. Anthropic's pptx skill, in the anthropics/skills repository, warns that the font names written into a .pptx are rendered by the user's PowerPoint. The skill's visual QA, the step where rendered slides are checked, goes through LibreOffice instead.

LibreOffice substitutes fonts that it doesn't have, and for some fonts the substitute has different widths. The mismatch can run either way: the QA preview may show overflow that the real deck won't have, or show text fitting when it won't fit in the real deck.